A warehouse-robotics firm embeds Claude in its operator console and is writing one runbook for keeping customers' safety data in a firm-held or customer-held bucket. The engineer groups the steps by cloud: one chapter for AWS and one for Google.

Grouping by cloud gives the wrong steps for Enterprise Frontier Safeguards (EFS), in beta for customer traffic. Setup follows the specific platform:

| Platform | Steps to follow |
| --- | --- |
| Claude Platform | The main setup steps |
| Amazon Bedrock | "Offer Enterprise Frontier Safeguards on Amazon Bedrock" |
| Claude Platform on AWS | "Setup on other platforms" |
| Claude Models on Google Cloud (Anthropic managed) | "Setup on other platforms" |
| Claude Models on Google Cloud (Google managed) | The Google Cloud setup steps for platforms |

The two AWS options therefore need separate chapters, as do the two Google options.